A property manager wants to extend an offer to a leasing agent today, although she has not finished calling the candidate's former employers. The offer letter template in the job-post-builder skill of Anthropic's Small Business plugin handles this under Conditions of Employment, which begins "This offer is contingent upon:" and lists four items.

The first two are successful completion of a background check and satisfactory reference checks, and each is marked for deletion if not applicable. The third is verification of the candidate's legal right to work in the named country or jurisdiction. The fourth is the candidate's execution of the company's standard Confidentiality and Intellectual Property Agreement, either enclosed or provided separately. She keeps the reference check line, drops the background check line because her company runs none, and fills in the country. The template requires review by qualified legal counsel before use.